**How do I fix "path escapes plugin directory" in Claude Code?**

That depends on whether the plugin is yours. If you only installed it and someone else maintains it, send the message to the plugin's author.

If you maintain it and the path is one the plugin declares, bring the referenced file into the plugin directory and refer to it with a relative path beginning with `./`, for example `./commands/deploy.md`.

A symlink needs a different repair. When the path itself, or a folder above it within the plugin, is a symlink that leads outside the plugin, replace the link with a copy of whatever it points to. Until then, Claude Code drops that one path and loads the rest of the plugin.